To survive outages, a developer who tags thousands of bird-sighting notes in bulk wrote a watcher script: whenever the cloud service storing the project's encryption key goes dark, it resubmits the whole bulk job to Claude.

With the Message Batches API on Claude Platform, that manual retry isn't needed while the batch is still live. The project's workspace has a customer-managed key (CMEK), a key the customer holds in its own key management service and Anthropic encrypts data with; access is through Enterprise Frontier Safeguards (beta) or Enterprise Data Controls. When the service can't be reached, the Message Batches API retries the affected requests itself.

The retrying ends at one of two points: the key becomes available again, or the batch expires. The developer's real job is restoring access to the key management service before expiry. Requests that fail because a key was revoked or disabled aren't retried.